A subtitle-translation service spent weeks finding the right thinking level on Claude Fable 5.1 and settled on `medium`. During the upgrade to Claude Fable 5.2, a developer plans to change the model and leave the rest of the configuration alone.

The `effort` value is one setting that shouldn't be copied over. Effort levels rank the same way across Claude models, so `medium` always sits between `low` and `high`. The amount of thinking that a level produces, however, can differ from one model to another. A value tuned on Claude Fable 5.1 or Claude Opus 5.5 may therefore not be the best one now.

Rerun the effort sweep, meaning the same set of test subtitles scored at each level, on Claude Fable 5.2. Begin at `high`, its default on the Claude API, and move down to `medium` wherever the service's evals hold.